Code, prompts, and file paths are never part of the latency, reliability, and usage-pattern data that Claude Code reports. That data goes to two kinds of destination, Anthropic and third-party logging infrastructure, with TLS protecting it in transit. Claude Code calls it usage metrics, and the opt-out is `DISABLE_TELEMETRY=1`. Opting out has a side effect: feature flags are no longer evaluated, so Remote Control (sessions executed on your machine and synced across devices) can stop being available.